Claude's current tokenizer, which arrived with Claude Opus 4.7, packs fewer words into a given token count than earlier models did. A span of 1M tokens equals roughly 555k words, or about 2.5M Unicode characters. Models that predate Claude Opus 4.7 fit around 750k words in that same 1M tokens, a difference of roughly 195k words.